# Design note: planning a skill catalog for a Claude connector

**Context.** Our MCP server will serve skills to Claude through the Skills extension on MCP revision 2026-07-28. It is a directory connector, which means Anthropic scans its skills. We have 130 draft skills.

**Catalog size.** A server's skill list is limited to 100 skills and 512 KiB. We will merge or cut drafts until no more than 100 remain. Each `skills/list` entry carries the skill's frontmatter and a `uri`, `digest`, and `size` for every file, so skills with many files add to the list's size. The release checklist will measure the list against 512 KiB as well as count entries.

**Folder contents.** Scanned skills must leave out archives, compiled code, minified code, and system files such as `.DS_Store`. Skill folders will be assembled from an explicit list of files, so that stray items from a developer's machine aren't included.

**Response time.** During a scan, our server has to return all of a skill's listed files in less than 55 seconds in total. We will time a full fetch of the largest skill before each release.

**Rollout timing.** After a connector starts to serve revision 2026-07-28, its skills can take a day to show. Later changes to the list can take hours to show in Claude chats. We will switch the revision at least a day before announcing the skills, and release notes for later changes will mention the possible delay.

**Tools.** Chats and Claude Code setups that can't load skills can still get our tool list, so tools that do the same job as a skill stay in `tools/list`.